**With the `bearer` type on a Claude Tag Bundle credential, I just pass the raw token and "Bearer" gets added, correct?**

You have to include the scheme yourself. In the Claude API's beta Create Bundle Credential endpoint, `auth.type: "bearer"` means "send these fixed headers", and each `value` is the complete header value:

```json
{
  "auth": {
    "type": "bearer",
    "headers": [{"name": "Authorization", "value": "Bearer sk_..."}]
  }
}
```

`headers` holds 1 to 16 items. A `name` can be up to 128 bytes, and a `value` up to 8,192 bytes. Values are never returned by the API. If the session already sent a header with the same name, the credential's header replaces it.